**`requests`**

`requests` gives the number of API requests within a row's scope in `GET /v1/organizations/analytics/user_cost_report`, a legacy endpoint for Claude Enterprise organizations. It is null whenever `group_by` includes `cost_type` or `token_type`, because the count has no per-component attribution; read it from the ungrouped response instead. For sandbox or code-execution events, the number counts execution spans rather than HTTP requests, and those rows surface with `product: null`.